Amara wrote a Claude Code plugin with a skill for drafting incident reports. Her tests show Claude scoring about the same with the plugin as without it, and the check that the skill was invoked keeps failing. She suspects the test setup is broken.

It probably isn't. `claude plugin eval` (Claude Code v2.1.269 or later) reports `Δ`, which compares runs with the plugin against no-plugin baseline runs. A `tool_used: Skill` grader is a pass/fail check on whether Claude called the Skill tool. If the plugin did load, `Δ` is near zero, and that grader fails, the result is usually a real finding: the skill's `description` doesn't trigger on the way the prompt is phrased.

Amara should adjust the skill's `description` and re-run the same suite:

```bash
claude plugin eval .
```

Each re-run makes real model calls that count against her plan's usage or API bill.